An engineer at a translation agency wants to see the actual records stored in the organization's Access Transparency log, since hashes alone do not show their content.

Entry bundles hold those records. In the transparency log (beta, for eligible customers), each event becomes a leaf entry, and the Compliance API serves groups of leaves at:

`GET /v1/compliance/transparency_log/tile/entries/{index}`

The body is `application/octet-stream` with leaf entries one after another, per the C2SP tlog-tiles specification. A big-endian `uint16` length precedes each entry, so her parser reads the length, takes that many bytes, and repeats.

Bundles behave like the log's hash tiles in addressing, partial form, caching, and errors. The `.p/{width}` suffix applies, a malformed index returns `400`, and a position beyond the current tree size returns `404`.